Paths are never resolved for you when you pass a bare string to a Claude Files API upload in PHP. A developer who has `$path = 'chapter1.txt'` and passes `$path` along ends up with a stored file whose entire body is the text `chapter1.txt`. The cause is how the Anthropic PHP SDK (0.43.0 and newer, no beta header) reads the `file:` argument of `$client->files->upload()`: a string is content. Reading from the path requires `fopen()` plus `FileParam::fromResource()`.

```php
use Anthropic\Core\FileParam;

$path = 'chapter1.txt';
$file = $client->files->upload(
    file: FileParam::fromResource(fopen($path, 'r'), contentType: 'text/plain'),
);
```